A PHP application with OpenTelemetry tracing in place may have one Claude API client whose calls should produce no spans. The Anthropic PHP SDK handles this per client, at construction time. Create that client with the named argument `openTelemetry` set to the boolean value `false`, and send the calls that need no SDK spans through it.

```php
use Anthropic\Client;

$quietClient = new Client(openTelemetry: false);
```